A museum's only programmer is setting up an agent to sort scanned catalogue cards and wants to know the least she has to write to give it file and shell abilities. In Claude Managed Agents, those built-in tools come from one entry in the agent's `tools` array, the prebuilt toolset `agent_toolset_20260401`. Only `type` is required in that entry:

```json
{ "tools": [ { "type": "agent_toolset_20260401" } ] }
```

Two optional fields shape it further. `default_config` carries settings for every tool at once, and `configs` is a list of overrides for individual tools. She should know that the bare form above enables all eight built-in tools, including `web_search` and `web_fetch`. Card sorting needs no web access, so she would add `configs` entries that set `enabled` to `false` on those two.